**Practice exercises: filling in the `auth` object for Claude Managed Agents vault credentials**

In Claude Managed Agents (beta), a vault stores one end user's credentials. Each credential is added in Python with `client.beta.vaults.credentials.create(vault_id=vault.id, display_name=..., auth={...})`.

**Exercise 1.** Linear's MCP server at `https://mcp.linear.app/mcp` accepts a fixed API key. Write the `auth` value.

*Answer.* A fixed bearer token, whether an API key, a personal access token or something similar, calls for `static_bearer`. No refresh flow is involved.

```python
auth={
    "type": "static_bearer",
    "mcp_server_url": "https://mcp.linear.app/mcp",
    "token": "lin_api_your_linear_key",
}
```

**Exercise 2.** Three OAuth 2.0 MCP servers each get an `mcp_oauth` credential with a `refresh` block. The first is used with a public client. The second expects the client secret through HTTP Basic authentication. The third expects it in the POST body. Give `refresh.token_endpoint_auth.type` for each.

*Answer.* In order, the values are `none`, `client_secret_basic` and `client_secret_post`. The field tells Anthropic how to authenticate the refresh call.

**Exercise 3.** The agent runs a CLI that reads its key from an environment variable. Which type applies, which field is its key, and what does the agent see?

*Answer.* Use `environment_variable`, keyed by `secret_name`, the name of the variable. It suits CLIs, SDKs and direct API calls. The sandbox contains an opaque placeholder, and the real secret replaces it at egress, so the agent never sees the value.

**Exercise 4.** What must be confirmed before relying on the answer to Exercise 3?

*Answer.* The CLI has to send the secret value verbatim in its outbound request. The sandbox also must not be self-hosted, because this type is not yet supported there.